The Zoho CRM connector for Claude uses OAuth for sign-in. After that, every action follows the user's Zoho CRM role and permissions. The consequence, as the connector's Claude marketplace listing puts it under security and access, is that Claude can only do what the user's account allows in Zoho CRM.